**Four mistaken beliefs about the Claude memory tool**

The memory tool, available on Claude 4 and later models, lets Claude save and retrieve information across conversations through the Claude API. Each belief below is wrong in a way that affects how an integration is built.

**"Claude saves the files itself."** Claude only requests file operations. The tool works client-side: the developer's application runs each operation, the memory resides wholly in that application, and the developer decides where and how it is stored.

**"Memory is a read-only reference."** Claude can create files, read them, update them, and delete them. The files persist between sessions, which lets knowledge build up over time without being held in the context window.

**"`/memories` has to be a real folder on disk."** The path is a prefix that the application's handler (the code that executes memory requests) maps onto storage of its choosing. A per-user directory works, and so do keys in a database. Whatever the backing store, the handler must keep every operation inside `/memories` as protection against path traversal.

**"Any new conversation inherits the old memory."** Continuity has two conditions. The later conversation sends the same `tools` entry, and the handler serves the same store. A handler that points at a different store gives Claude different memory.

A related point concerns zero data retention (ZDR). The memory tool is ZDR eligible, and the developer controls retention of the client-side memory storage, but restrictions apply to Covered Models.